**Design note: review window, limits and stored data**

Risk detection in self-hosted Claude Managed Agents has two separate time spans: how far back a check looks, and how long its results are stored.

*The review window.* A check examines sessions of the selected agents from the last 28 days, whichever supported inference provider you use: the Claude API, Amazon Bedrock, Claude Models on Google Cloud (Google managed), or Microsoft Foundry. Older sessions fall outside it. Checks also skip very large sessions, so an unflagged session was not necessarily reviewed. Spend has a limit of $2,000 USD a day at list prices.

*A shorter window for pausing.* A **High risk** session is flagged and, where email is set up, goes in the email after a daily check. It counts toward automatic pause of the agent only if it was created in the last 24 hours. **Medium risk** sessions are flagged with no email.

*Storage.* Reviews are kept in your database without expiry until you set `risk_detection.retention_age` (`CMA_RISK_DETECTION__RETENTION_AGE`), which covers both reviews and past checks. Deleting a session leaves its review in place.

*Consequences of setting retention.* Deletion begins roughly a minute after the change is applied. It can't be undone, and turning risk detection off doesn't stop it. A value below `672h` is not honored: if `risk_detection.serve` is unset and the server offers risk detection, the server uses `672h` instead and still deletes data, and if you set `serve: true` yourself, the server doesn't start.